A contractor building a video overlay for a museum's remote tour guides is stuck. Her code starts the overlay and draws a logo on the very next line, yet nothing appears and nothing tells her why.

The camera mode guide in the Zoom plugin of Anthropic's knowledge-work-plugins repository describes this race condition and labels it critical. Zoom Apps SDK camera mode, which overlays graphics on the user's camera feed, uses CEF (Chromium Embedded Framework). CEF takes time to initialize, and drawing too early fails silently.

The guide's quick start waits for CEF by placing its drawing calls in a handler for the `onRenderedAppOpened` event:

```javascript
await zoomSdk.runRenderingContext({ view: 'camera' });

zoomSdk.addEventListener('onRenderedAppOpened', async () => {
  await zoomSdk.drawParticipant({
    participantUUID: myUUID,
    x: 0, y: 0,
    width: rtWidth, height: rtHeight,
    zIndex: 1
  });
});
```

Here `rtWidth` and `rtHeight` hold the virtual camera frame size, and `myUUID` identifies the user.